Adding or changing a saved server entry for the experimental `mcpdo` client means opening the catalog file and editing it directly, since no `mcpdo` command modifies the catalog. To use a different file, pass `--catalog` or set `MCP_CATALOG_PATH`, just as with the other MCP Inspector clients. Without either override, `mcpdo` reads its catalog from the default path, `~/.mcp-inspector/mcp.json`.